**Where do Claude Code managed settings live in the Python SDK?**

*Hi! I'm new to scripting against our organization and I'm a bit lost. I'd like to work with Claude Code's managed settings from Python, but I don't know where in the Anthropic SDK to start looking. Is it one object or several?*

Start at `client.beta.organization.claude_code.managed_settings`, a beta namespace on the Anthropic Python SDK client. It splits into three sub-resources:

- `configuration`, which has `retrieve` and `update` methods
- `rbac_groups`, for the settings of individual RBAC (role-based access control) groups, with `retrieve`, `list`, `delete` and `set`
- `rbac_group_default`, which has `retrieve` and `update` methods

All three are served under /v1/organizations/claude_code/managed_settings/, and each sub-resource's name forms the next path segment. For example, `configuration` maps to /v1/organizations/claude_code/managed_settings/configuration.